**After my app returns the file contents, what kind of edit request should I be ready for from Claude's text editor tool?**

Plan for two common ones, and for the chance of none. Having examined a file or directory, a supported model such as `claude-opus-5-6` might send `str_replace`, which swaps a specific piece of existing text for new text, or `insert`, which adds text at a specific line number. Correcting a misspelled variable suits `str_replace`; placing a new comment at a chosen line suits `insert`. Each arrives as a tool use request in the Messages API response, and your code makes the change. An edit is not guaranteed: Claude might move straight to explaining what it found.